Measured batch timings are the basis for forecasting what comes after translation in the Claude Code Migration Kit. From them Claude estimates how long the survey build will take, or Steps 5–6 where Step 4 was dissolved, and gives two figures: wall-clock minutes and active-attention minutes. The forecast is delivered alongside the burndown every time a batch gate is reached, as instructed by `prompts/04-translation-kickoff.md`, the kit's Step 3 prompt.